**Worked example: a marathon goal with athletedata**

Consider a runner with a Garmin watch who has added athletedata to Claude. Runners are one of the five groups that the plugin's Claude marketplace listing addresses; the others are cyclists, triathletes, HYROX athletes and strength athletes. The listing presents the plugin as an AI fitness coach inside Claude. Each request below matches a capability that it describes.

**First request: "Is my marathon goal realistic in the time I have?"** The listing names this assessment directly, and it applies equally to a half or an Ironman goal.

**Second request: "How am I recovering?"** Here the relevant measures are sleep, HRV (heart rate variability), resting heart rate and readiness. The plugin lets Claude compare each with the runner's own baseline.

**Third request: "How much of my running is easy?"** Claude can show how the runner's training time divides between easy and hard.

**Fourth request: "Break down my last long run."** Workout detail reaches laps, heart rate, power and pace, and zones. The runner could go on to ask about personal records, VO2max (maximal oxygen uptake), FTP (functional threshold power), or power or pace curves.

**Fifth request: "Build me a full training plan."** According to the listing, Claude then creates structured workouts in the runner's own zones and sends them straight to the Garmin, where one tap starts them. A COROS, Suunto or Apple Watch could receive them as well, and the runner could have asked for a single session instead.